Cleaning up configuration for a C# karaoke-booth management app, a developer deleted two lines that looked unused, and the Claude client now throws an error. One line held a value beginning with `wrkspc_`, and the other held an address.

The app uses `AnthropicGoogleCloudClient`, the beta C# client for Claude Models on Google Cloud (Anthropic managed), the Anthropic-operated Claude API reached through a Google Cloud project. This client needs a workspace ID or a base URL, and it raises an error when it has neither. Restoring `ANTHROPIC_GOOGLE_CLOUD_WORKSPACE_ID` fixes the problem, as does setting `WorkspaceId` on `GoogleCloudClientOptions`. The ID is listed in the Claude Console under Settings > Workspaces. Setting `ANTHROPIC_GOOGLE_CLOUD_BASE_URL` is the alternative that lifts the requirement.

Two groups of routes don't need the workspace ID: organization-level routes, whose paths start with `/v1/organizations/`, and user profile routes at `/v1/user_profiles`.